HyperFrames is a plugin made by HeyGen. It appears in the Claude plugin marketplace on claude.com, where its listing names HeyGen as the maker and links to the plugin's source. HeyGen sums up the plugin in four words: "Write HTML, render video." By that description, HTML is what gets written, and a video is the rendered result.